Ibrahim works in a repository with several packages, and each one has its own `build` folder. When Claude Code asks permission to delete one, he used to deny the request and ask which directory the command would run in before approving a second attempt.

The Bash permission prompt, which appears before a shell command is approved, answers that question itself. Claude Code 2.1.353 (December 18, 2026) improved it for an `rm -r` that stands on its own and uses a relative path, such as:

```bash
rm -rf build
```

For a command like this, the prompt shows the folder that the command runs in, so Ibrahim can tell which `build` is meant. Both conditions apply: the `rm -r` must be on its own, and the path must be relative.